**Q: Why won't the customer-inquiry-intake skill just make the bid call for me? It has read the whole RFQ.**

Reading the RFQ does not give it everything the call depends on. The customer-inquiry-intake skill in Anthropic's Claude for Manufacturing plugin instructs Claude: "Recommend with reasoning. Never decide." The stated reason is that the skill does not know about the customer relationship or the strategic reason to take a marginal job. It therefore returns a bid or no-bid recommendation with the reasoning behind it, and it never asserts a no-bid as a decision. The choice to pursue or drop the job belongs to the estimator.